To see which default settings were resolved for an agent's tools, look at the toolset entry in the response after creating the agent. A sample shows `{"enabled": true, "permission_policy": {"type": "always_ask"}}` as the resolved defaults and an empty list of per-tool configurations. The defaults are in `default_config` and the list is `configs`. Both fields belong to the `agent_toolset_20260401` entry in `tools`, as returned by Create Agent (`POST /v1/agents`) in the Managed Agents beta of the Claude API.